platform.claude.com hosts the current Claude Platform documentation, and the Anthropic SDK repositories on GitHub are the other current reference. Cached copies, such as the language-specific files bundled with the claude-api skill, may be outdated. When a fetch of the live documentation fails because of a network issue or a changed URL, the cached content can be used, noting its cache date and telling the user that the data may be out of date.